# Decision guide: should a Claude Code prompt hook set `continueOnBlock`?

A prompt hook (`type: "prompt"`) has a Claude model evaluate an event and reply with `ok` and, when blocking, a `reason`. The optional `continueOnBlock` field affects what follows `ok: false`, but only on some events. Find your event below.

## Events where the field changes the result

| Event | Default | With `continueOnBlock: true` |
| :- | :- | :- |
| `PreToolUse` | The call is denied, the turn ends, and the reason is a warning line in the chat | The call is denied, and Claude gets the reason as the tool error and can adjust |
| `PostToolUse` | The turn ends, and the reason is a warning line in the chat | The reason is fed back to Claude and the turn continues |
| `TeammateIdle`, or `TaskCompleted` at the end of a teammate's turn | The teammate goes idle, and the reason appears in its transcript | The teammate receives the reason and keeps working |

Set the field when you want work to carry on after the block. On `PreToolUse`, doing so is equivalent to a command hook's `permissionDecision: "deny"`.

## Events where the turn continues anyway

`PostToolUseFailure` and `TaskCreated` return the reason to Claude as a tool error. `TaskCompleted` on a `TaskUpdate` call delivers it as the tool result. In all three cases the turn continues whatever `continueOnBlock` says, so leave it out.

## Events where the turn ends

On `PostToolBatch`, `UserPromptSubmit`, and `UserPromptExpansion`, `ok: false` ends the turn and shows the reason as a warning line. These three events end the turn on `decision: "block"` regardless of `continue`.